Margins, talent and regulation are the three pressures that Anthropic says financial services executives are facing. In Anthropic's account, these executives are turning to AI technology because they want faster, better answers, and AI is changing their industry rapidly. The claim appears in "Claude for the financial industry", a guide that the company publishes on claude.com.